**Worked example: animating an uploaded image with slack-gif-creator**

Suppose a user uploads a picture named `file.png` and writes, "Animate this for Slack: zoom in on it, spin it, then fade it out." Anthropic's slack-gif-creator skill, from the anthropics/skills GitHub repository, gives Claude a technique for each part.

The environment needs three Python packages, installed with `pip install pillow imageio numpy`.

Interpretation comes first. The skill tells Claude to judge from the request whether an uploaded image should be used directly or only as inspiration. "Animate this" points to direct use, whereas "make something like this" would point to inspiration. The image is loaded with PIL, the imaging library the skill relies on:

```python
from PIL import Image

uploaded = Image.open('file.png')
```

For the zoom in, the image is scaled from 0.1 to 2.0 and the center is cropped. A zoom out would run the scale from 2.0 to 1.0 instead. Motion blur from a PIL filter can be added for drama.

For the spin, the image turns around its center with the call below. A linearly changing angle gives a rotation, and an angle taken from a sine wave gives a wobble.

```python
image.rotate(angle, resample=Image.BICUBIC)
```

For the fade, the skill offers two routes. One is to create an RGBA image, which carries an alpha (opacity) channel, and adjust that channel. The other is to blend two images:

```python
Image.blend(image1, image2, alpha)
```

This request calls for a fade out, so alpha goes from 1 to 0. A fade in would take alpha from 0 to 1.